**My sync loop rewrites the same IP allowlist over and over and now gets 429s. No-op writes shouldn't count, and don't these share the general Admin API quota?**

They do count, and the quota isn't shared. The Claude Admin API's IP allowlist endpoints (beta, header `admin-ip-allowlist-2026-10-22`) have their own rate limits, separate from those of other Admin API endpoints. Each organization gets 300 read requests per minute and 60 write requests per minute. A write that leaves the list unchanged still uses one of the 60.

A 429 response means you went over one of those limits. Wait for the time given in the `retry-after` header before sending again. Your loop can also read the list first and skip the write when nothing differs.